**`/hooks` as the first check for silent skill hooks in Claude Code**

The `/hooks` command lists the hooks configured in a Claude Code session. It is the first thing to run when hooks declared in a skill's frontmatter don't fire after you or Claude invoke that skill. Run it in the same session. If none of the skill's hooks appear, the skill may be under a plugin-only lock or past a hook limit. In either case Claude Code runs the skill without any of its frontmatter hooks. When neither explanation fits, check whether the frontmatter failed to parse.